**Q: I've got a dashboard in Claude that I'm fairly happy with, and I added the Perplexity Computer plugin because I'd like to carry on with it over in Perplexity. Where do I actually click, and what happens afterwards?**

Use Claude's Share > Export > Send to menu. From there you send the dashboard to Perplexity Computer, which rebuilds it in a new thread. That thread is where you can keep working on the dashboard in Perplexity. The order of events is therefore short: the dashboard starts in Claude, leaves through Share > Export > Send to, and gets rebuilt by Perplexity Computer in a fresh thread. Usage of the plugin is billed against your Perplexity account credits.